**Q: We'd like copies of our agent conversations in storage that we run ourselves. Does the Claude Agent SDK for TypeScript have anything for that, and what about the sessions we already have?**

Look at `sessionStore`. Version 0.2.113 of the Claude Agent SDK for TypeScript added it as an option on `query()` and on the session helper functions, for mirroring session transcripts to external storage. It was released as alpha.

The same release shipped the supporting pieces:

- The types `SessionStore`, `SessionKey` and `SessionStoreEntry`.
- `InMemorySessionStore`, a reference implementation of a store.
- `importSessionToStore()`, which migrates existing sessions into a store.

For the sessions you already have, `importSessionToStore()` is the function to use, while the `sessionStore` option handles the mirroring of transcripts.